**Evaluate before deploying**

Results measured on one kind of task may not predict results on a different kind, so pre-deployment evaluation should use the actual work the application will do. On Claude Platform this applies to the effort level, the setting for how many tokens Claude spends responding. Its impact differs from one task type to the next. Testing candidate values of `output_config.effort` against specific use cases shows how each performs there.